`tool_runner`, a beta method reached at `client.beta.messages.tool_runner` in the Anthropic Python SDK, returns a runner that is consumed with a `for` loop. Each pass of the loop corresponds to one API request. Whenever a response calls one of the functions listed in `tools`, the runner executes it and hands the result back to the model on the following pass.

```python
from anthropic import Anthropic, beta_tool

client = Anthropic()


@beta_tool
def get_weather(location: str) -> str:
    """Get the weather for a given location.

    Args:
        location: The city and state, for example, San Francisco, CA
    """
    return "68°F, Sunny"


runner = client.beta.messages.tool_runner(
    max_tokens=1024,
    model="claude-opus-5-6",
    tools=[get_weather],
    messages=[{"role": "user", "content": "What is the weather in SF?"}],
)
for message in runner:
    print(message)
```